**Where is `deleted_at` for a conversation removed in the Word add-in?**

*A user deleted a conversation in Claude for Microsoft 365. I assumed the Compliance API would flag it as deleted or drop it, but it's still listed as if nothing happened.*

That assumption doesn't hold for these add-ins. Deleting a conversation in Claude for Microsoft 365 (Excel, PowerPoint, Word, Outlook) is a client-only action. The same is true of the Claude add-ins for Google Docs, Google Sheets, and Google Slides. The Compliance API, whose session endpoints serve Claude Enterprise organizations, doesn't reflect the deletion.

These conversations are local sessions, returned by `GET /v1/compliance/apps/sessions/local`, and local session objects have no `deleted_at` field at all. The session remains in the list until retention removes it, so your integration cannot detect an add-in deletion from these endpoints.